**Our tool names and descriptions are polished. Now I'm writing the part that actually runs when Claude calls a tool. What matters there?**

Two practices apply at execution time in Claude API tool use. First, always validate the inputs before running the tool. Second, handle errors gracefully and return an informative message so that Claude can adapt. This plain Python handler for a weather tool does both, where `fetch_weather` stands for your own function:

```python
def run_get_weather(tool_input):
    location = tool_input.get("location")
    if not isinstance(location, str) or not location:
        return "Error: location is required, e.g., San Francisco, CA"
    try:
        return fetch_weather(location)
    except LookupError:
        return f"Error: no weather data found for {location}"
```

The check happens before any work is done, and each failure path produces text that tells Claude what went wrong.